# Review checklist: a TypeScript browser driver

Use this list when reviewing a subclass of `BetaAbstractBrowserToolset20260801`, the beta browser toolset class in Anthropic's TypeScript SDK. Such a subclass is a driver, which operates a browser on Claude's behalf through operations called members.

**Are members declared as methods?** Reject arrow-function fields. The SDK discovers members on the prototype, so each one must use method syntax.

**Is the `type` member spelled correctly?** In TypeScript its name is `type_`, with a trailing underscore.

**Are inputs typed?** A member is given the call context plus a typed input object. The types should come from the SDK:

```typescript
import type { BetaBrowserNavigateInput } from "@anthropic-ai/sdk/resources/beta";
```

A Python port of the driver would take the same type from `anthropic.types.beta`.

**Do tabs behave consistently?** The state report from `browserState` must show exactly one active tab whenever any tab is open. Confirm too that each member accepting a `tab_id` acts on the named tab.

**Are refusals and dialogs shaped properly?** Both belong in the report's `state_changes`. A navigation blocked by the driver's request hook is `{ type: "navigation_refused" }`, and a native dialog the driver dismissed is `{ type: "dialog_dismissed", kind, message }`. The Python equivalents are `anthropic.tools.browser.BetaNavigationRefused()` and `anthropic.tools.browser.BetaDialogDismissed(kind=..., message=...)`.

**Is error text controlled?** Members should catch exceptions and throw `ToolError` with text the author wrote. The SDK leaves local paths visible in member errors, so a raw exception message goes to Claude with any path it contains. Read the `ToolError` messages in the URL policy, file policy and `confirm` callable as well, since Claude receives them word for word and they should contain no local paths.